An IT lead at a veterinary software vendor has two Claude integrations to submit to Anthropic. The hosted one signs users in with a homemade password scheme and communicates over SSE. The one that runs on a clinic's computer ships with packages nobody has updated in years.

The Anthropic Software Directory Policy addresses both kinds of Model Context Protocol (MCP) server. Remote MCP servers that connect to a remote service and require authentication must use secure OAuth 2.0 with certificates from recognized authorities, so the homemade sign-in has to be replaced. Remote servers should support the Streamable HTTP transport. SSE may be supported for the time being, but it will be deprecated in the future.

Local MCP servers must be built with reasonably current versions of all dependencies, including packages in `node_modules`. The clinic-side server needs its packages updated before submission.